**Q: I'm installing the sandboxes chart for self-hosted Claude Managed Agents with internet access. Do I have to block my own cluster's addresses by hand?**

Only some of them. The `cma-sandboxes` Helm chart, which runs the pods where agents execute tools, already blocks four private ranges: `10.0.0.0/8`, `172.16.0.0/12`, `192.168.0.0/16`, and `100.64.0.0/10`. A cluster's API endpoint usually has a public address, though, so with `egress.mode: publicInternet` a sandbox could reach it. Put that address under `egress.clusterCIDRs` in the chart's values file, `cma-values.yaml`, along with any pod, service, or node range that falls outside those four.

```yaml
egress:
  mode: publicInternet
  clusterCIDRs:
    - 203.0.113.10/32   # the cluster's API endpoint
```

On GKE, print the endpoint with `gcloud container clusters describe my-cluster --format 'value(endpoint)'`, using your cluster's name.